An engineer maintaining a customer support bot notices three symptoms after adding his 150th tool. Requests take longer, the bill has grown, and the bot picks the wrong tool more often. He still sends every tool definition with every request.

The Claude Cookbook recipe "Tool search with embeddings", a Python guide that runs on `claude-sonnet-5-5`, describes this wall. Providing all tool definitions upfront consumes the context window, increases latency and costs, and makes it harder for Claude to find the right tool. Applications with dozens of specialized tools reach the problem quickly, and beyond about 100 tools the upfront approach becomes impractical. At 150 tools, his bot is past that point. The recipe's remedy is semantic tool search: he stops front-loading definitions and gives Claude a single `tool_search` tool that returns relevant capabilities on demand.